An engineer at headquarters reports that the certificate fingerprint Claude Code shows does not match the one in the rollout announcement. Colleagues working from another site see a match. The headquarters network inspects encrypted traffic.

That inspection can explain the difference. Claude Code, in early access in Claude for Government, shows users the first 16 characters of the gateway's TLS certificate fingerprint and asks them to trust it. Where a network inspects TLS connections to the gateway, users behind the inspection see the fingerprint of the certificate that the inspection presents for the gateway's host.

The administrator gets that fingerprint from the team that runs the inspection and publishes it beside the one from the Anthropic representative. She also warns staff that each time the certificate a device sees changes, its user confirms the new fingerprint and signs in again.